**Briefing for support leads: reading a customer-research brief**

*What produces it.* The brief comes from customer-research, a skill in the customer-support plugin of Anthropic's knowledge-work-plugins repository on GitHub. Given a customer question, a product topic or an inquiry about an account, the skill researches it across multiple sources and combines what it finds, with clear attribution and a confidence score.

*How it is laid out.* The template runs in this order: Answer, Confidence, Key Findings, Context & Nuance, Sources, Gaps & Unknowns, Recommended Next Steps. The top of the template reads:

```
### Answer
[Clear, direct answer to the question — lead with the bottom line]

**Confidence:** [High / Medium / Low]
[Explain what drives the confidence level]
```

Key Findings are arranged source by source, and each entry under Sources says what that source contributed.

*Where the open items are.* Gaps & Unknowns records two things: what couldn't be confirmed, and what might need verification from a subject matter expert. Recommended Next Steps gives an action for the case where the answer needs to go to a customer, an action for the case where more research is needed, and the person to consult for verification if needed.

*What changes for customer answers.* When the research is meant to answer a customer question, the skill tells Claude to flag product roadmap, pricing, legal or security topics that may need review. Claude is also to point out if the answer departs from what may have been communicated earlier, to propose suitable caveats for the customer-facing response, and to offer to draft that response.